While testing a deploy script, a developer at a running-coach app published a half-finished draft of the instructions that the agent uses to build training plans. She wants that one draft removed. Her first instinct is to delete the whole package and upload it again.

The Claude Platform Skills API offers a narrower call. The package is a custom skill, the draft is one of its versions, and Delete Version removes a single version:

```http
DELETE /v1/skills/{id}/versions/{version}
```

She puts the skill's ID in `{id}` and the draft's version in `{version}`. This operation is separate from Delete Skill, which is `DELETE /v1/skills/{id}` and targets the skill itself. Both use the same HTTP method, so the path decides which one runs. To check which versions exist first, she can call List Versions, `GET /v1/skills/{id}/versions`.